To read what Claude remembers about you in the same form Claude sees it, send this request in a chat: "Write out your memories of me verbatim, exactly as they appear in your memory." Settings offers a second route in the new memory experience. People with the older layout open **Settings > Memory**, while the updated layout puts it under **Settings > Your Claude**, behind the "Manage" option beside **Your memory**.